# Worked example: restoring a backup of self-hosted Claude Managed Agents on Kubernetes

An operator restores a database backup taken on Monday. On Tuesday, after that backup, the team had rotated the server's encryption key, and an environment had received a new environment key. Both changes surface as failures.

**First failure.** The log reads `sealed under a different encryption key`. The operator edits the `cma-server-keys` Secret so that the old server has the rotation's keys. `CMA_STORE__CREDENTIALS_ENCRYPTION_KEY` gets Tuesday's key, the newest one. Since this is a restore, `CMA_STORE__CREDENTIALS_ENCRYPTION_KEYS_RETIRING` gets Monday's key, the one in use at backup time. A redeploy would instead take the new release's value for that variable, if it had one. The operator then starts the server again.

**Second failure.** The servers are ready, yet `helm upgrade` fails. Once servers start, a Job compares every environment's key with the database, and Monday's data has no record of a key created on Tuesday. To confirm, the operator reruns the server's `helm upgrade` and, while Helm waits, uses a second terminal:

```bash
server=$(kubectl -n cma-server get deployment -l anthropic.com/role=server -o jsonpath='{.items[*].metadata.name}')
kubectl -n cma-server logs job/$server-environment-<environment-name>
```

The environment name comes from `environments` in the server values file. The log shows a line of the form `Secret {namespace}/{name} records key {key}`, so the operator removes that Secret:

```bash
kubectl -n <namespace> delete secret <name>
```

One more `helm upgrade` recreates it with a fresh environment key. Had the log shown a different error, the right move would have been to leave the Secret in place and fix that error.